The browser and computer use SDK toolsets, beta classes in the Python and TypeScript SDKs for browser and desktop agents, don't support the same models on every platform. Six models appear on all of the lists: Claude Opus 5.5, Opus 5, Opus 4.8, Sonnet 5.5, Sonnet 5, and Haiku 5.5. Other models depend on the platform. Claude Opus 5.6, for example, is listed for the Claude API and Claude Platform on AWS, but not for Amazon Bedrock or Microsoft Foundry (hosted on Azure).